**For a local MCP server over stdio, I can just print my debug logs to stdout, can't I?**

No. Anthropic's mcp-builder skill (anthropics/skills on GitHub) states in its best practices reference that stdio servers should NOT log to stdout and should use stderr for logging. The stdio transport communicates over the standard input and output streams and runs as a subprocess of the client, with simple setup and no network configuration. It is the recommended choice for local integrations, command-line tools, integration with desktop applications, and single-user, single-session scenarios, so it suits a local server well.